A part or process can sometimes fit more than one commodity row in a plant's table of approved suppliers. When two rows are plausible, the right move is a question to the buyer about which row applies, with no guess made on their behalf. Any match that is made comes with its row and its reason stated, for instance a drawing note calling for black oxide. These are the commodity-matching instructions that the Claude for Manufacturing plugin gives Claude in its `supplier-quote-request` skill, at step 8.